After pulling the company's existing agreements into a renewal list, a contracts administrator has two questions. Several entries came back marked for attention, and he is unsure whether he has to repeat the import every month.

Both answers come from Mode 3 of the renewal-tracker skill in the commercial-legal plugin of Anthropic's claude-for-legal repository, the mode that scans the connected contract system (the CLM) and DocuSign to fill the renewal register. The skill has Claude flag any agreement whose renewal date can't be determined from metadata, because a human needs to read those contracts. The flagged entries are his reading list.

A monthly import isn't the design. The scan is a one-time bulk load. After that, ingest happens at review time, when saas-msa-review or vendor-agreement-review finds a renewal clause and hands off a record.